Zoom Rooms is one of the 47 tags in the Zoom Phone API reference kept by the rest-api skill of the Zoom plugin, in the anthropics/knowledge-work-plugins repository. The tag contains 10 operations, and every path starts with `/phone/rooms`. Together they list, add, get, update and remove Zoom Rooms, and they assign or remove a room's calling plans and phone numbers.

```
GET    /phone/rooms
POST   /phone/rooms
GET    /phone/rooms/unassigned
GET    /phone/rooms/{roomId}
PATCH  /phone/rooms/{roomId}
DELETE /phone/rooms/{roomId}
POST   /phone/rooms/{roomId}/calling_plans
DELETE /phone/rooms/{roomId}/calling_plans/{type}
POST   /phone/rooms/{roomId}/phone_numbers
DELETE /phone/rooms/{roomId}/phone_numbers/{phoneNumberId}
```